**True or false: a self-check on authoring Agent Skills**

An Agent Skill gives Claude instructions through a `SKILL.md` file that loads when it is relevant. Decide on each statement before reading the answer.

**1. Write the full documentation, then create evaluations for it.**
False. Evaluations come before extensive documentation. Run Claude on representative tasks without a Skill, record the specific failures or missing context, and build three scenarios that test those gaps. This order keeps the Skill aimed at real problems instead of imagined ones.

**2. A built-in runner executes Skill evaluations.**
False. There is currently no built-in way to run them. Developers can create their own evaluation system.

**3. Evaluations decide whether a Skill is effective.**
True. They are the source of truth for measuring Skill effectiveness.

**4. Claude needs a special system prompt before it can draft a Skill.**
False. Claude models handle the format natively, so neither a special system prompt nor a "writing skills" skill is needed. A direct request produces properly structured `SKILL.md` content with appropriate frontmatter and body.

**5. To improve an existing Skill, give test scenarios to the instance that uses it.**
False. That instance, called Claude B, should receive actual tasks from real workflows. Note where it struggles, succeeds or makes unexpected choices, and continue the observe-refine-test cycle as new scenarios arise.

**6. Teammates' usage can show things your own usage doesn't.**
True. Share the Skill, watch how others use it, and fold in their feedback to address gaps in your own usage patterns. Ask whether it activates when expected, whether the instructions are clear, and what is missing.